**How does Claude stay oriented on very long tasks?**

*I'm planning an agent job too large for one context window. Is it hopeless once the first window fills, or can Claude keep track of where it is?*

Such a job can span several windows. Claude's latest models, covered by Anthropic's prompting guidance for Claude 4.6 and later and Claude Haiku 4.5, handle long-horizon reasoning with strong state tracking. Claude keeps its orientation through extended sessions by making incremental progress: it advances steadily on a few things at a time and avoids attempting everything at once. The capability shows most clearly across multiple context windows or task iterations. Claude can work on a complex task, save the state, and then continue in a fresh context window.